**I've drafted a letter to ZUS in Polish and the wording is clumsy. Does Lawtern for Claude have anything that improves text I've already written?**

The redakcja skill is the one for this. Part of the Lawtern plugin for Claude, it carries out linguistic, stylistic and formal editing of Polish legal texts, applying Lawtern's own editing rules. Letters to ZUS are named among the documents it handles, together with letters to offices and other authorities. The skill also edits contracts, settlements, terms and regulations ("regulaminy"), individual clauses, pleadings and opinions. Its name is the Polish word for editing. Lawtern's listing says that its answers are informational and do not constitute legal advice.